# Incident review: the dashboard that reported 50-token prompts

This review describes an illustrative incident in a service that calls the Claude Messages API with prompt caching.

**Symptom.** The service answers questions about a product manual. After a `cache_control` breakpoint was placed at the end of the manual, the "prompt size" chart fell to about 50 tokens per call. An on-call engineer suspected that the manual was no longer being sent.

**Investigation.** The service streams its responses, so the engineer looked at the `message_start` event, which is where caching metrics arrive during streaming. A non-streamed call reports them within `usage` in the response. A typical call showed:

```json
{
  "cache_read_input_tokens": 100000,
  "cache_creation_input_tokens": 0,
  "input_tokens": 50
}
```

The manual was intact. All 100,000 of its tokens came from the cache, nothing new was written, and the user's question added 50 tokens after the breakpoint. Claude processed 100,050 input tokens.

**Cause.** The chart plotted `input_tokens` alone. That field leaves out anything read from the cache or written to it, so with caching active it covers only what follows the last breakpoint.

**Fix.** The chart now plots a sum:

```text
total_input_tokens = cache_read_input_tokens + cache_creation_input_tokens + input_tokens
```

**Follow-up.** The team kept the three fields as separate series too. When caching works well, `input_tokens` is typically far below the total input sent, and the split among the fields is what helps in understanding both costs and rate limits.